**Q: Our identity provider groups are organized around app access, not around teams like finance or sales. Do we have to rebuild them to get per-team smart reports in Claude?**

No rebuild is needed. When identity provider (IdP) groups don't map to functional teams, a Claude Enterprise organization can push department and cost center as SCIM attributes and filter smart reports on those values instead. SCIM is the provisioning mechanism that sends user data from your IdP to Claude.

Most IdPs can map their department and cost center user attributes in the SCIM app configuration, using the SCIM enterprise extension paths `urn:ietf:params:scim:schemas:extension:enterprise:2.0:User:department` and `urn:ietf:params:scim:schemas:extension:enterprise:2.0:User:costCenter`. Once values are flowing, they appear as filter options when you create a new report.